Active, deleted and unknown are the three status variants that the beta Claude API names for RBAC (role-based access control) Groups in its Claude Code managed settings resource. They appear as `BetaClaudeCodeRBACGroupStatusActive`, `BetaClaudeCodeRBACGroupStatusDeleted` and `BetaClaudeCodeRBACGroupStatusUnknown`, and together they make up the union type `BetaClaudeCodeRBACGroupStatus`. For a summary of a group's managed settings, the RBAC Groups resource has the object type `BetaClaudeCodeRBACGroupManagedSettingsSummary`.